After some account housekeeping, Ingrid's nightly lint job stops starting. It is a Claude Code cloud scheduled task, a saved job that runs automatically in the cloud (research preview), and under **History** it shows: "The last run didn't start because its environment couldn't be found or used."

Each task uses a cloud environment, which controls network access, environment variables and setup scripts. To check it, Ingrid opens the task's detail page, opens the menu next to its name, selects **Edit** and finds the cloud environment selector.

* If it reads **Unavailable environment**, that environment was archived or is no longer available to her account. She chooses another one there and saves her changes.
* If it reads anything else, she retries with **Run now** on the detail page, or picks another environment in the selector and saves.

The warning clears once a later run starts.